Organization-managed plugins in Claude exist on Team and Enterprise plans. They are plugins that an owner distributes through plugin marketplaces, or that users publish and an owner approves for the organization library. They are distinct from plugins a colleague shares directly, which appear under Shared with you. Members can't edit organization-managed plugins, a restriction that keeps shared tooling consistent across the team. Available ones are listed on the Discover tab, where members can add them on their own.